**`onComplete` versus `onCompleteFuture()` in the Anthropic Java SDK**

`onComplete` and `onCompleteFuture()` are the two routes for finding out how an asynchronous Claude stream ended. They differ in how a failure is tested. `onComplete(Optional<Throwable> error)` is overridden in an `AsyncStreamResponse.Handler`, where `error.isPresent()` signals a failure. `onCompleteFuture()` is called after `subscribe()`, and the test in `whenComplete` is `error != null`.

```java
// Inside an AsyncStreamResponse.Handler
@Override
public void onComplete(Optional<Throwable> error) {
    IO.println(error.isPresent() ? "Something went wrong!" : "No more chunks!");
}
```

```java
client.async().messages().createStreaming(params)
    .subscribe(chunk -> IO.println(chunk))
    .onCompleteFuture()
    .whenComplete((unused, error) ->
        IO.println(error != null ? "Something went wrong!" : "No more chunks!"));
```